A chat bot used by engineers at an aquarium-maintenance company accepts a lookup command. Typing an ID should show the uploaded water-testing instructions that it names, and typing an ID plus a revision should show that revision. Right now the bot pulls whole lists and filters them in memory.

The instructions are custom skills for a Claude Managed Agents agent, and Claude Platform's Skills API can fetch single items directly, with one operation per level:

```
GET /v1/skills/{id}                       Get Skill
GET /v1/skills/{id}/versions/{version}    Get Version
```

Get Skill returns one skill, so it serves the command with only an ID such as `skill_abc123`. Get Version returns one version of that skill, so it serves the command with both arguments. The bot counts the arguments, fills in `{id}` and, when given, `{version}`, and drops its filtering code.